To shrink the bill for a spreadsheet-cleanup agent, a developer at an accounting software firm halved the allowed reply length on his Claude API requests. He expected tighter work. Instead, some jobs now break off unfinished and he still pays for them.

The setting he changed, `max_tokens`, caps a single response, and the model cannot see it. Lowering it therefore does not make the model economize. Turns that needed more room are discarded and still billed. The control meant for saving money is the effort parameter, which the model can see and which governs how much thinking, tool calling, and self-verification it does. He should restore a generous cap, 64,000 for agentic work, and try a lower effort level such as `medium` or `low` on a sample of real jobs. Lower effort usually generates fewer tokens, and he should check accuracy before shipping it.